# Ordering the conversation after a tool call with Claude Sonnet 5.5

Three kinds of content can compete for the position after a tool call in an agent on the Claude API: the tool results, words the user typed while the tool ran, and a notice from the harness, the program that executes tools and builds each request. Their arrangement affects whether Claude Sonnet 5.5 accepts the user's words as genuine or suspects prompt injection, which is malicious instruction text arriving through content the model reads.

The layout to use is:

```text
user message
  tool_result
  tool_result
  text block with the user's words
mid-conversation system message
  harness notice
```

The user's words form a text block in the same user message as the `tool_result` blocks, following the last of them. They never go inside a `tool_result`, because Claude Sonnet 5.5 misreads that position more often than any other. A harness notice comes afterward in its own mid-conversation system message, and no block ever mixes a notice with user text.

A typical notice is the silence reminder. When a run of consecutive tool-calling steps, five for example, produces neither text nor a progress update for the user, the harness adds a one-turn reminder after the latest tool results. It is sent as a turn-scoped system message, a beta feature:

```text
The user hasn't heard from you in a while: say in a few words what you're doing, then continue.
```

Two rules govern reminders over time. If the turn remains quiet after two or three, the harness sends no more, because frequent harness text after tool results can look like injection to the model. Reminders already sent stay in the history on later requests, which leaves the prompt cache and preserved thinking intact.